**New to this: will I get some alert if Anthropic fails to deliver an organization webhook event?**

You won't. In the Claude API's organization webhooks beta, Anthropic sends no notice when it drops an event, disables an endpoint, or skips an event because the endpoint is disabled. You need your own catch-up routine, which reads current state through the API.

Run it on a schedule, for example daily, and also:

- when you first add event types to an endpoint
- after your endpoint has an outage
- after you turn an endpoint back on

Begin every run by confirming that the endpoint's `state` is `enabled`. Next, inspect the resources behind each event group you use: user profiles, customer-managed encryption keys, or customer-owned storage buckets.